**New to tool use here. My tool responds quickly, yet Claude takes ages to get through 20 pages of results. What's going on?**

The loop itself is the likely cost. In a normal tool loop on the Claude API, the model asks for a call, your code runs it, and the result goes back into the conversation before the model can request the next one. The model is sampled again after every round, so 20 pages fetched one after another mean 20 round trips, each with its own time to first token (the wait before any response appears). On top of that, the model reads every result in full, even if it only needs their total. Programmatic tool calling and bigger pages both reduce these round trips.